Both-directions coverage extends beyond search in Claude Platform's eval health checklist: it also governs evals of refusals, tool use and escalation. For each of these behaviors, the case set needs items where the behavior should occur and items where it should not. A refusal eval, for example, includes requests to decline and requests to fulfill. The stated reason is that one-sided evals produce one-sided optimization, so tuning against half the picture pushes the system toward a single response.